A recruiting assistant is being rebranded. Employers already link their organizations to its live app to be billed for Claude usage, and the developer needs to swap the logo and update the homepage. She worries that a review will limit new connections to test users in the meantime. Her company receives invoices from Anthropic for API usage.

In Linked billing, a beta feature of Claude Platform OAuth, that limit applies while a live app's change is in review or not approved. Her organization has invoiced billing, meaning it is invoiced and buys no prepaid credits, so its changes don't go to review. An edit saves when she clicks **Save changes** in the Claude Console, and a logo change saves when she uploads or removes the logo. No domain check, confirmation, or review comes afterward, so she should check the file before uploading it.